An archivist's developer, Ines, has a task with so many pieces that a single agent conversation cannot keep track of them all. She needs many helpers working at once under a plan that lives somewhere else.

Recipe 08 of the Claude Agent SDK cookbook in anthropics/claude-cookbooks, "Orchestrate Subagents at Scale with Dynamic Workflows", is meant for scaling beyond what one context window can coordinate. A dynamic workflow is triggered from the Agent SDK. Claude writes a JavaScript orchestration script for the task, and a runtime executes that script across a fleet of parallel subagents in the background.

The recipe contrasts subagents and workflows by asking who holds the plan: the model's context or a deterministic script. In a dynamic workflow, the script holds it. Ines can work through the notebook `08_Dynamic_workflows.ipynb` in the `claude_agent_sdk` folder.